A project manager plans to request servers, test capacity and sign-offs once her team finishes designing its modernization. A colleague warns her that those requests may sit in other people's queues.

Anthropic's article "How to prepare for AI-driven code modernization projects" supports the warning. Much of Step 4, putting the prerequisites in place, runs through teams outside the modernization: platform or infrastructure for the host, QA or release engineering for test capacity, and security and compliance for approvals. Each of those teams often has its own backlog or approval process.

The article advises opening the conversations early, as soon as the requirements are identified. That is often while Steps 1 through 3 are still underway: defining the target, creating the certificate of conditions each change must meet, and setting the promotion policy for review.